A green dashboard can mislead. The team behind a bedtime-story app counts every Claude API call with HTTP status 200 as a success, yet parents keep reporting stories that end halfway through a scene.

The app streams its responses over server-sent events (SSE), a format that delivers the reply in pieces over one connection. With streaming, the Claude API can send the 200 first and still hit an error afterward. Such a mid-stream error arrives as an error event, and the standard handling by HTTP status code does not apply to it.

Automatic retries do not cover this case either: the Claude SDK doesn't retry an error in a stream. The app has to catch the error in the code that reads the stream and decide for itself what to do next. The success metric should count streams that finish without an error, not 200 statuses.